`const`, like `enum`, is subject to capitalization drift when its value is a string and the model is Claude Mythos Preview or any Claude model numbered 5.5 or lower. Structured outputs on these models doesn't guarantee letter case for either keyword, so the returned string may differ from the schema in capitalization alone. The usual spot is the first letter of a word that comes after a space. Both forms of the feature are affected: JSON outputs and strict tool use (tools with `strict: true`).